`ANTHROPIC_BASE_URL` is a risk when it names a proxy or gateway and the Anthropic Terraform provider (`anthropics/anthropic`, beta) holds an organization admin credential for the Claude API. In that case the provider can send the admin token to the proxy or gateway. Prefix each Terraform command with `env -u ANTHROPIC_BASE_URL`, which runs it without the variable:

```bash
env -u ANTHROPIC_BASE_URL terraform apply
```